An organization that wants to know how its security settings for chat, Cowork, and Claude Code line up with Anthropic's configuration best practices can see all three together in a single view. That view is the security center, a page in Organization settings that became available in beta to Claude Enterprise customers on November 5, 2026.